`client.beta.agents.create` and `client.beta.sessions.create` each carry one half of an MCP (Model Context Protocol) server setup in Claude Managed Agents (beta). The agent's half is the declaration in `mcp_servers`, which has no auth. The session's half is `vault_ids`, which attaches the vault or vaults holding credentials for those server URLs. In the TypeScript SDK, with an existing `environment` and `vault`:

```typescript
const agent = await client.beta.agents.create({
  name: "MCP Agent",
  model: "claude-opus-5-6",
  mcp_servers: [
    { type: "url", name: "my-tools", url: "https://my-mcp-server.example.com/sse" },
  ],
  tools: [{ type: "mcp_toolset", mcp_server_name: "my-tools" }],
});

const session = await client.beta.sessions.create({
  agent: agent.id,
  environment_id: environment.id,
  async_tools: { type: "enabled" },
  vault_ids: [vault.id],
});
```